A paraplanner preparing a rebalance notices that the client's investment policy statement (IPS) hasn't been looked at for a year and a half, and she worries that the work must stop until it is refreshed. The portfolio-rebalance-review skill in Anthropic's Claude for Financial Advisors plugin says otherwise. It tells Claude to check the IPS's own "last reviewed" date against the firm's stated review cadence. When no cadence is on file, the default is to flag anything not reviewed in the last 12 months, which the skill calls a common industry norm for fiduciary accounts, and to ask the advisor for the firm's actual policy. With no cadence on file, her client's document would therefore be flagged. The staleness is noted alongside the drift table, and the skill says not to block the rebalance on it.